"Many sessions, one durable body of knowledge" describes a pattern for long-running agent systems in which work fans out across sessions and fans back in to a lasting store. Orchestration belongs to a long-lived server, which also holds the credential. Teaching this fan-out/fan-in pattern is the declared purpose of The Research Desk workshop for Claude Managed Agents. Since the server dispatches the analyst sessions, the README says the fan-out continues even when the user's laptop lid is closed.